Owen, a data engineer, is already logged in to the GitHub CLI on his workstation, yet Claude Code won't start a cloud session from his local repository. It says `GitHub isn't connected to your Claude account, so this repository can't be cloned in the cloud.`

The missing piece is a GitHub connection on his Claude account, and there are two ways to make one. Since he has a GitHub CLI login, he can run this at the Claude Code prompt to connect that login to his Claude account:

```text
/web-setup
```

Alternatively, he can connect an account in the browser at https://claude.ai/connect-github. Either route also covers a connection that has expired. After connecting, Owen should wait a minute and then rerun the command that was refused.